**How to Use the Amazon Location Service Plugin with Claude**

The Amazon Location Service plugin, found in the Claude plugin marketplace on claude.com, walks developers through building maps, places search, geocoding, routing and other geospatial features into an application, along with authentication setup, SDK integration and best practices.

**Step 1: Choose the feature.** The plugin bundles implementation guides for four kinds of work:

- dynamic map rendering, with style customization, markers and popups
- text and nearby search with autocomplete
- multi-stop route calculation with turn-by-turn navigation
- address input workflows

**Step 2: Ask Claude.** The plugin is used by asking Claude to help add location features to a project. Its listing offers these example prompts:

- "Add an interactive map to my web app using Amazon Location Service"
- "Implement a places search autocomplete with Amazon Location Service"
- "Calculate a driving route between two addresses and display it on a map"
- "Set up geocoding to convert addresses to coordinates in my app"
- "Add address verification to my checkout form using Amazon Location Service"

**Step 3: Expect certain practices to be recommended.** According to its listing, the plugin emphasizes best practices, and two are named. It favors resourceless operations as a way to reduce deployment complexity, and it favors the bundled JavaScript client as a way to simplify web integration.